The Sentry connector in Claude Tag links Claude to Sentry so that it can pull errors and stack traces into incident threads. This works in any channel where the connector is on. A team discussing an incident in such a channel can have Claude bring the relevant Sentry error and its stack trace into the thread. The connector is added under Organization settings > Claude Tag > Claude's connectors.